**Decision guide: is the failure on Claude's side or on your site's side?**

When a website embedded in an MCP App's view (a rendered instance of the app's UI in Claude) doesn't appear in its `<iframe>`, the console message tells you where to work.

**Work on your site's response headers if:**

- *The error names `X-Frame-Options`.* Your site answers with `DENY` or `SAMEORIGIN` in that header and offers no `frame-ancestors` directive.
- *A Content Security Policy error names `frame-ancestors`.* The header may be missing `https://claude.ai` or the sandbox host, the host under `claudemcpcontent.com` from which your connector's views load. This error has one other cause outside the header: the view has no fixed sandbox host.

**Work on the origin declaration and on whether Claude allows it if:**

- *A Content Security Policy error names `frame-src`.* Claude withheld permission for the origin in this view, and no request reaches your site.

**For a custom connector, which a user adds by URL, read Claude's own report.** It is the console line beginning with `[mcp-ext-apps-host]` that names `frameDomains`, the field in which you declare origins.

| Wording in the line | Are embedded sites available? | Remaining explanations |
| - | - | - |
| `was opened without the sites its resource declares` | Yes, for this connector in this conversation | The origins weren't allowed, or they failed Claude's own check |
| `Not among the sites that Claude allows this connector to show` | Possibly not | Embedded sites aren't available for custom connectors where the view opened, or the connector doesn't count as custom |

Embedded sites in custom connectors are open to a limited set of organizations, and not in every conversation.